An administrator in a Claude Enterprise organization may want a build pipeline to publish plugin releases, or may need to switch the version that members receive. The same administrator might list every inventoried plugin, decide who has access to each one, pull down a plugin's files for inspection, or vet a Git marketplace ahead of connecting it. All of these tasks are handled by one interface, the Plugins API.